The dbt plugin for Claude states its aim on its Claude marketplace listing: to make dbt "a native part of your AI workflow." According to that listing, the plugin helps users understand their project, ship changes, and answer questions from their data faster, "with full context and less friction." These benefits are the listing's own description of the plugin.